**Reading a client log: four sends, four different fates**

Below is a condensed log from a service that supervises one outcome in Claude Managed Agents (beta). An outcome is a rubric-graded task that loops through work, grading and revision. This session does not use async tools.

```text
10:02  running          user.message "keep going"       accepted
10:09  requires_action  user.message "use Q3 figures"   400
10:31  budget_reached   user.message "wrap up"          400
10:32  budget_reached   user.interrupt                  accepted
```

**10:02.** The message went through, but it should be deleted from the client. The agent continues until a terminal result without prompting. Mid-outcome messages are optional and are for nudging direction.

**10:09.** This was a real nudge sent at the wrong time. With `stop_reason: requires_action` the session is waiting on the client and takes only settle events, a class that excludes steering messages. A chained `user.define_outcome` would have drawn the same 400. Had the session used async tools, the steering message would usually have been accepted.

**10:31.** A session paused at its budget is also limited to settle events. Both a steering `user.message` and a chained `user.define_outcome` are 400s here.

**10:32.** This line is the misleading one, because nothing failed. At the budget pause an interrupt is accepted and ignored, so the outcome remained active while the service believed it had stopped.

Compare an interrupt sent at 10:02, while the agent was working. There `user.interrupt` pauses the outcome, marks it `result: "interrupted"` and leaves the session `idle`, ready for a new outcome or a conversational turn. The service should therefore confirm a stop by seeing the `interrupted` result, not by the absence of an error.